Turning on the waiting room and muting on entry for an existing Zoom meeting does not require resending its topic or schedule. According to the rest-api skill of the Zoom plugin for Claude, the body of the PATCH request can be limited to what should change, whether that is only `topic` or only `settings`:

```javascript
// Only update settings
await updateMeeting(accessToken, meetingId, {
  settings: {
    waiting_room: true,
    mute_upon_entry: true
  }
});
```

Here `updateMeeting` is the skill's Node.js wrapper for that request, and the technique is called a partial update.